**One-liner to debug the agent listing in `ant`?**

*Listing agents gives me a result that I don't expect. What do I type to see the HTTP exchange?*

Run this:

```bash
ant --debug beta:agents list
```

The command has three parts. `--debug` is a global flag of the `ant` CLI, written here right after `ant` and before the resource and action. `beta:agents` is the resource: agents are in beta, so they live under the `beta:` prefix. `list` is the action.

The CLI prints the exact request and response, headers and body included, to stderr, and it redacts API keys. The request portion begins with `GET /v1/agents HTTP/1.1`, followed by headers such as `Host` and `Anthropic-Beta`.